**Diagnosing Claude Code rules and sandbox settings that don't apply as expected**

A rule file that loads for every file, or may not load, can have a broken frontmatter line such as an unclosed quote, or an unclosed bracket or brace in `paths`. Managed `sandbox` settings don't count when another managed source comes first. CLAUDE.md, rules, skills and agents may have been saved as UTF-16. Claude Code 2.1.359 (January 5, 2027) added warnings for these cases. Startup flagged UTF-16 in CLAUDE.md and rules, `claude doctor` flagged the sandbox case, and all of them appeared in `/status`.